Removing a user from a Claude Team or Enterprise organization is not the same as deleting that user. The removed person's account and data continue to exist after the removal. Permanent deletion is a separate step: an Owner or Primary Owner of the organization has to ask Anthropic Support to delete the removed user's account and data. Once Support carries out that deletion, it is permanent and can't be undone.